In The 2026 State of AI Agents Report, organizations surveyed by Anthropic and the research firm Material in late 2025 reported that AI agents freed up more time across the entire software development lifecycle. The report gave 58% for planning and ideation. For code generation, documentation, testing and review, it gave 59% each, so the figures were nearly level across all of these stages.